# Design note: a small client for Update Workspace

This note records three decisions for an internal tool that calls Claude's Update Workspace endpoint, `POST /v1/organizations/workspaces/{workspace_id}`, on the Claude API and on Claude Platform on AWS.

**Separate request and response shapes for `data_residency`.** The Workspace object in Anthropic's example response reports `allowed_inference_geos` as `"unrestricted"`, `default_inference_geo` as `"global"` and `workspace_geo` as `"us"`. Only the first two are listed as request parameters. The tool therefore never posts a response's `data_residency` object back unchanged. It builds the request from the two accepted fields and treats `workspace_geo` as something to display.

**Store times and the compartment as strings.** The example returns `created_at` as `"2024-10-30T23:58:27.427722Z"` and `archived_at` as `"2024-11-01T23:59:27.427722Z"`, so the tool parses timestamp text and does not expect integers. The `compartment_id` is a UUID-style value, `"f8a7b6c5-4d3e-4f1a-8b9c-0d1e2f3a4b5c"` in the example, and is kept as received.

**Make authentication a replaceable step.** On `api.anthropic.com` the tool adds `Authorization: Bearer $ANTHROPIC_API_KEY`. Claude Platform on AWS needs more than a different token, because its example has no Bearer header and signs the request with AWS SigV4. Signing draws on the Region, the access key ID, the secret access key and the session token, which curl receives through these options:

```bash
--aws-sigv4 "aws:amz:$AWS_REGION:aws-external-anthropic" \
--user "$AWS_ACCESS_KEY_ID:$AWS_SECRET_ACCESS_KEY" \
-H "x-amz-security-token: $AWS_SESSION_TOKEN"
```

The tool reads `AWS_REGION`, `AWS_ACCESS_KEY_ID`, `AWS_SECRET_ACCESS_KEY` and `AWS_SESSION_TOKEN` in AWS mode and `ANTHROPIC_API_KEY` in Claude API mode.